A contributor fixes a streaming bug in one file of the anthropic-sdk-python repository and asks a reviewer whether the job is done. The reviewer points to the other places that need the same fix.

The repository's CLAUDE.md says a fix to one sync or async twin, meaning the matching sync and async versions of the same code, goes to the other. The same holds for stable and beta code. A change in `lib/streaming/_messages.py` also belongs in `_beta_messages.py`, and `resources/messages/` pairs with `resources/beta/messages/`.

The `create` method has siblings too. Behaviour added to `create`, such as the `DEPRECATED_MODELS` warning, also goes on `stream`, `parse` and `tool_runner`. Before closing the pull request, she checks the async version and the beta version of her fix.